**Duplicate entries in my eval's errors file: bug?**

*After a few resumes of my Claude app eval, `errors.jsonl` lists the same case and rep three times, and that pair now also has a good row in `results.jsonl`. Should I dedupe or clean up?*

That's the expected shape. The errors sidecar, `errors.jsonl`, holds attempts that failed before producing a scorable output, and it is append-only across resumes. A `(case, rep)` pair, meaning one repetition of one case, appears once for each failed attempt, so three lines mean three failures. When that pair later succeeds, its row in `results.jsonl` supersedes the error rows. Leave the old lines in place and read the success as the outcome.